An override for a particular database or user has to be changed along with the main setting when self-hosted Claude Managed Agents servers go from PgBouncer transaction mode to session mode for the 0.20.0 upgrade. The edit is made in the provider's settings or in `pgbouncer.ini`. Operators who run PgBouncer themselves then issue its `SHUTDOWN` command and bring it back up. In every one of those places, the setting is `pool_mode` and the value it takes is `session`.